A data analyst holds an account ID, a client ID and a client secret for her company's backend Zoom app, and she wants to turn them into something she can send with API calls.

For a Server-to-Server OAuth app, the Zoom plugin's Authentication Guide (in Anthropic's `knowledge-work-plugins` repository) shows a POST to `https://zoom.us/oauth/token`. The `Authorization` header is `Basic` followed by the base64 encoding of `clientId:clientSecret`, the content type is `application/x-www-form-urlencoded`, and the body names the `account_credentials` grant together with the account ID:

```bash
curl -X POST "https://zoom.us/oauth/token" \
  -H "Authorization: Basic $(echo -n '{clientId}:{clientSecret}' | base64)" \
  -H "Content-Type: application/x-www-form-urlencoded" \
  -d "grant_type=account_credentials&account_id={accountId}"
```

Zoom answers with an access token that lasts 1 hour.